The Runway Dev plugin in the Claude marketplace comes with stated limitations. What it provides is integration guidance and account-management tools. Media generation is not part of that: video, images and audio are generated through the Runway API in the developer's own application. In addition, a Runway Dev account is required to access project resources.